A customer-managed encryption key (CMEK) is a key from an organization's own AWS KMS, Google Cloud KMS, or Azure Key Vault that Anthropic uses to encrypt certain data that Claude stores at rest. Attaching one is a lasting commitment. After the key is attached, it can't be removed, and it can't be replaced with a different key.